**An admin enabled Skill content scanning for our org. I add my custom Skills through the Claude Console rather than by script, so those get scanned, right?**

They don't. Skill content scanning is an option that Claude Enterprise organizations can turn on, and it applies to custom Agent Skills uploaded in two places: claude.ai and Claude Cowork. Uploads through the Claude Console are outside its coverage, and so are uploads through the Skills API (`/v1/skills` endpoints). Switching from the Console to a script therefore wouldn't change anything. For Skills that arrive by either route, stick to trusted sources, meaning Skills you created yourself or obtained from Anthropic, and thoroughly audit anything from an untrusted or unknown source before use.